**A tool call that worked yesterday now comes back from the MCP server with `HeaderMismatch`. Should my client give up, or resend the same thing?**

Refresh the tool definition, then retry. In MCP Streamable HTTP (protocol version 2026-07-28), `HeaderMismatch` (code `-32020`) can mean that required `Mcp-Param-*` headers, which mirror tool parameters annotated with `x-mcp-header`, are missing or differ from the body. In that case the client SHOULD call `tools/list` and check whether the tool's `inputSchema` has changed. For instance, a parameter may now carry an annotation that your earlier copy lacked. The client then retries the original request with the appropriate headers. This recovery is a SHOULD-level recommendation, and it covers rejections caused by those parameter headers.